**Measuring the continuation of a paused turn**

Elias operates a long-running data-cleaning agent. A turn has paused, and he holds a token for continuing it. He wants to know how large the follow-up request is, but he fears that measuring it would spend the token.

The Claude API's beta `POST /v1/messages/count_tokens` endpoint accepts the optional `resumption` parameter for this purpose: it lets a developer count the request that continues a paused turn. Three rules apply:

- The request must match the paused request in the fields that the counting endpoint accepts.
- The block that the resumption token stands for is counted.
- Counting does not use the token up.

Elias therefore builds the counting request from the same field values as the paused request and includes `resumption`. The token remains available when he actually continues the turn.